**Encrypted, memory-only threads must be fine for HIPAA, right?**

*I read that Claude message threads stay encrypted in memory, so I assumed the feature is HIPAA eligible.*

That assumption is wrong. Message threads, the beta Messages API feature that keeps a conversation on the server so you send only new messages, have the HIPAA status "Not eligible" for `/v1/messages` requests that include `thread`. A workload that must meet HIPAA requirements can't rely on them, however the data is held.

Threads also don't support organizations that have HIPAA readiness enabled. The API rejects most unsupported thread requests with a 400 error and the code `thread_unsupported_request`, and the value `hipaa` in `error.details.unsupported` identifies this cause. In that case, send the full conversation without `thread`.